A warehouse supervisor wants to know how consistent his operation is, and he would also like to compare the unevenness of picking times, measured in minutes, with that of parcel weights, measured in kilograms. The statistical-analysis skill in Anthropic's Data Analyst plugin describes four measures of spread. Standard deviation shows how far values typically fall from the mean and suits normally distributed data. The interquartile range (IQR), the distance from the 25th percentile (p25) to the 75th (p75), is robust to outliers and suits skewed data. The coefficient of variation (CV), StdDev / Mean, compares variability across metrics with different scales, which fits his minutes-versus-kilograms question. Range, max minus min, gives a quick sense of the data's extent but is sensitive to outliers.